**Questions a team lead asks before adopting ultrareview**

Ultrareview is Claude Code's cloud-based, multi-agent bug review, started with `/code-review ultra` or the `claude ultrareview` subcommand. It is in research preview, and its pricing may change.

**Does our plan's included usage cover it?**
No. It is a premium feature billed against usage credits.

**Do we get trial runs on Team or Enterprise?**
No. Those plans have no free runs, and the organization is billed. They also need Claude Code v2.1.321 or later and access to cloud sessions. The 3 free runs belong to Pro, Max and Ultra, as a one-time allotment per account that doesn't refresh.

**What should we budget per review?**
Typically between $5 and $25, with the size of the change setting the amount. The launch dialog displays the matching estimate.

**Why was a developer's launch blocked?**
One cause is billing: a paid review can't start until usage credits are turned on for the account or organization. Claude Code links users who can manage billing to the billing settings. Running `/usage-credits` is the way to check or change the setting from Claude Code.

**Will a CI run pause to confirm billing?**
No. Running `claude ultrareview` yourself is the consent to the billing and terms prompt. It also consents to the whole-repository fallback, in which every tracked file is reviewed because no merge base exists. The run doesn't stop to confirm either one.

**What if Claude runs the subcommand?**
When Claude launches it for you, through the Bash tool for example, Claude Code refuses the whole-repository review.